If a ledger, payment processor or other system is unavailable during a month-end close, the gap is to be reported openly, with no made-up figure put in its place. The unavailable system gets named, and that statement appears in the close packet that summarizes the month. Claude receives this instruction against inventing numbers from month-end-prep, one of the skills in the Small Business plugin that Anthropic publishes.